**`agent.yaml` manifests in claude-for-legal**

The `agent.yaml` files in the managed-agent cookbooks of Anthropic's anthropics/claude-for-legal repository use the real field names of `POST /v1/agents`, plus a few conveniences that the deploy script resolves. Four of them concern the system prompt and skills:

```
system: {file: ../../<plugin>/agents/<agent>.md, append: "..."}
system: {text: "..."}
skills: [{from_plugin: ../../<plugin>}]
skills: [{path: ../../...}]
```

The first becomes the inlined file contents plus the appended text, and the second becomes plain text. The third uploads every `skills/*` under that directory. The fourth resolves to `skills: [{type: custom, skill_id: <uploaded-id>}]`.